A statistics tutor built in Go has Claude run code to check students' answers. Its developer prints the standard output of every run and cannot tell a script that printed nothing from an execution error.

In the Anthropic Go SDK, `CodeExecutionTool20260521Param` declares the code execution tool. It is non-beta and is used on `client.Messages.New`. Results come back as a `BashCodeExecutionToolResultBlock`, whose `Content` is a union that holds either a result or an error. Checking `b.Content.Type` first separates them: `"bash_code_execution_result"` marks a result with `Stdout` and `ReturnCode`, and anything else is an error with `ErrorCode`.

```go
switch b := block.AsAny().(type) {
case anthropic.BashCodeExecutionToolResultBlock:
    if b.Content.Type == "bash_code_execution_result" {
        fmt.Println("stdout:", b.Content.Stdout, "exit:", b.Content.ReturnCode)
    } else {
        fmt.Println("error:", b.Content.ErrorCode)
    }
}
```